Reviewing code that calls Claude through AWS, a developer can check the model string against the service being targeted. A string beginning with `anthropic.` is in the Amazon Bedrock format. A bare string with no provider prefix, identical to the one the first-party Claude API takes, is the correct format for Claude Platform on AWS, the service that Anthropic operates through AWS infrastructure. In a Python request to that service, the argument should read:

```python
model="claude-sonnet-5-6"
```